A university lecturer on a Windows laptop wants to work on course code stored on a department server. Claude Desktop stops at the sign-in with the card "Claude's SSH sign-in helper isn't working on this computer". She selects **View details**, and the `What failed:` line says `its token file could not be written`.

The helper is a program that displays the OpenSSH client's prompts. This message applies to Windows and means Claude Desktop couldn't write a file under the user's `%TEMP%` folder. The step to take is to try again.

She shouldn't uninstall or reset the app's MSIX package, even if the card suggests reinstalling, because on Windows that can delete data kept in the package.